A demand letter cannot be drafted without an intake in the claude-for-legal litigation-legal plugin, and a material demand also needs the intake's strategic block filled in; in either failing case Claude is instructed to refuse. The intake is read from `~/.claude/plugins/config/claude-for-legal/litigation-legal/demand-letters/[slug]/intake.md`. Demand-letter practice, house style and the seed-doc table come second, from `~/.claude/plugins/config/claude-for-legal/litigation-legal/CLAUDE.md`. These two loads are the opening steps of the demand-draft skill.